Neon's connector for Claude exposes seven tools whose names concern schemas, migrations and queries. They are `compare_database_schema`, `complete_database_migration`, `complete_query_tuning`, `describe_table_schema`, `explain_sql_statement`, `get_database_tables` and `inspect_database`. The connector's Claude marketplace listing includes them in its tool list, alongside a description that mentions inspecting and diffing table schemas, applying migrations and tuning slow queries.